**Async tools and reading a run's outcome**

Async tools let an agent in Claude Managed Agents (beta) read how a workflow run ended while a call waits on your client. A workflow run is one execution of the agent's multi-agent program, and its end gives the agent a turn to read the outcome. That turn comes later when the session is at its budget or the primary thread waits on your client. After an interrupt it might not come, so send a `user.message` or read the `result` of `workflow_run.status_ended` yourself.